Sometimes the server in Claude Managed Agents (beta) comes to no determination about a tool call, and the decision passes to your client. That is the waiting case under the `auto` permission policy. The other policy that hands the decision to the client is `always_ask`. To allow or refuse a call that is waiting for either reason, the client needs the call's ID, which it sends as `tool_use_id` in an event of type `user.tool_confirmation`.